A bakery's wholesale portal drafts order confirmations with Claude from Go. Its logs show one hung attempt eating nearly the entire deadline, leaving the automatic retry almost no time. The developer had assumed that each retry started with a fresh clock.

In the Anthropic Go SDK, a context's timeout keeps counting down across retries, so a 5-minute context is 5 minutes shared by every attempt. A separate limit per attempt comes from `option.WithRequestTimeout()`, passed after the params:

```go
ctx, cancel := context.WithTimeout(context.Background(), 5*time.Minute) // all attempts together
defer cancel()

message, err := client.Messages.New(
	ctx,
	anthropic.MessageNewParams{
		MaxTokens: 1024,
		Messages: []anthropic.MessageParam{
			anthropic.NewUserMessage(anthropic.NewTextBlock("Confirm an order of 40 rye loaves.")),
		},
		Model: anthropic.ModelClaudeOpus5_6,
	},
	option.WithRequestTimeout(20*time.Second), // each attempt
)
```

Now a stuck attempt ends after 20 seconds, and the retry has most of the 5 minutes left.